Four CSS classes carry the color coding in S&P Global's earnings-preview-beta report template. `class="pos"` shows positive values in green (#0d7a3e), `class="neg"` shows negative values in red (#c0392b), `class="neutral"` shows neutral or flat values in gray (#555), and `class="highlight-row"` gives the subject company's row a light blue background. Figures are numbered in sequence ("Figure 1:", "Figure 2:" and so on), and every chart and table has "Source: S&P Capital IQ" beneath it. Figures 1-8 sit on pages 3-5, while the Consensus Estimates table on page 2 has no number.